**If Brian Impact Foundation used Claude to speed up application review, I assume each candidate ended up getting fewer reviews?**

The foundation reports the opposite. "We tripled the number of reviews for each candidate," said project director Soomin Syd Kim in Anthropic's customer case study, which lists the result as 3x more reviews per candidate. According to the case study, Claude accelerates the process of reviewing fellowship applications at Brian Impact Foundation, and this enables the team to study every applicant deeply and select fellows based on the most thorough review possible.